An engineer at a help-desk automation vendor marked a retailer as eligible early on, when the vendor had only the zero data retention (ZDR) terms with Anthropic. The retailer's `storage` feature has been `inactive` ever since.

A mark made under only the ZDR terms leaves `storage` in that state, so the vendor has to redo the mark to move the retailer to Enterprise Frontier Safeguards (EFS) on Claude Platform. The steps run in this order:

1. Finish setting up the vendor's organization, including the EFS terms.
2. Get the Anthropic account team's confirmation that this customer can be marked for EFS, and wait for it.
3. Move the retailer's ZDR requests to 30-day retention, or pause them.
4. Remove the existing mark.
5. Mark the retailer again.
6. Check the retailer's status, and wait for Anthropic's approval of the user profile before moving requests to a workspace with EFS on.